**How to Build and Trim the Social Studies Teacher Plan**

Alongside student worksheets, Anthropic's `k12-lesson-differentiation` skill produces a teacher plan document with `id: teacher_plan`. The skill's social studies reference gives Claude these instructions for structuring it and keeping it short.

**1. Map the outline to sections.** An outline defines the content and order of the document's `sections`. Each `##` heading becomes one section, and the body under it becomes that section's blocks. The outline includes headings such as these:

```markdown
## Learning Objective
## Differentiation Overview
## Tier Design
```

**2. Choose block types.** The standard, the misconceptions and the exit ticket go in `from_shared` blocks. The bold fields go in `labeled` blocks.

**3. Measure against the budget.** The plan has a maximum of 3 pages, which in practice means about 1,200 words rendered.

**4. Check the usual culprit.** The most common overrun is a Worksheet tasks line that restates worksheet content instead of naming it. That line lists each tier's printed tasks in order, so the fix is to give task names and drop the repeated text.

**5. Cut in the right order.** Tier sections and the overview are tightened before anything is taken from the closers, which are Flexible Grouping, Why this works and Next Steps.

**6. Keep the required parts.** "Why this works (1)" and "Why this works (2)" are both required. Neither may be removed to meet the length budget, and tier section prose is cut first.